Ingrid's platform is approved to send policy attestations when it registers customers with the Claude API. She found one customer on an eligibility list and needs to say so, and a colleague suggests simply declaring that they checked the definition themselves.

In the `policy_attestations` parameter of the beta Create User Profile endpoint (`POST /v1/user_profiles`, with the `platform-efs-attestation-2026-11-05` beta header), each value has one of two types. `list` says the platform found the end customer in a version of the attestation key's eligibility list, named by `eligibility_list_id`, prefixed `elst_`:

```json
{
  "policy_attestations": {
    "efs_edc_20261119": { "type": "list", "eligibility_list_id": "elst_..." }
  }
}
```

`policy` says the platform itself applied the definition in the key's policy. Only platforms that Anthropic has approved to apply the definition themselves may use it; others use `list`. Ingrid's list match calls for `list`.